Before rolling out Claude's combined chat-and-tasks interface to his accounting practice, Henrik wants a checklist of what has to be switched on first. He assumes he must enable every Cowork option he can find.

Only one organization setting is required. The unified Claude experience, listed for Team plans as Chat and Cowork unified, needs Cloud code execution and file creation to be on, because longer tasks run remotely in an Anthropic-managed cloud environment. It doesn't require Cowork to be on, and it doesn't require Cowork in the cloud either, so Henrik can leave those two settings as they are.

One condition rules it out for now: the unified experience isn't available yet for organizations that use zero data retention (ZDR). If his practice doesn't use ZDR, he confirms the code execution setting and then turns on Chat and Cowork unified in Organization settings > Capabilities.